**What a managed profile may still contain under the Enterprise Admin Console**

Not every managed setting has to disappear when a Claude Desktop fleet migrates to the Enterprise Admin Console. On devices that need a network proxy, the network proxy keys remain in place. An administrator who wants to keep a profile deployed can do so when it is limited to app-behavior keys and `forceLoginOrgUUID`.